**Q: Can I log Claude Opus 4's entire raw reasoning from the API response? I'd like to read every step while debugging.**

Not in readable form under the default announced on May 22, 2025. For extended thinking in Claude 4 models, such as Claude Opus 4 and Claude Sonnet 4, the default behavior was to return a summary of Claude's full thinking process. That summary is the part you could read in your logs. The full thinking was also in the response, but encrypted: it came back in the `signature` field of the `thinking` block output. For debugging under that default, the summary was the legible view of the model's reasoning.